Dimitri, an engineering manager, comes back from lunch to find that his research run has finished. He likes the third job on the ranked list and starts copying its description into a new prompt by hand.

He doesn't need to. When a `/big-bets` run in Claude Code completes, Claude posts the results in the cloud session where the run happened. Dimitri replies in that session with the job's number, `3`, and Claude takes on that job. If artifacts are available to him, there is a second route: he opens the linked artifact, clicks **Start** on the job he wants, and sends the message that has been prepared for him. The `/big-bets` command is in public beta on some plans and is unavailable in organizations with the HIPAA configuration.